**Q: I'm new to this. With Datadog's Temper, the AI describes what it wants and something else does the compiling, kind of like a regular compiler. Have I got that?**

You have, and Datadog's VP of engineering, Sesh Nalla, uses the same comparison. Temper is Datadog's kernel that verifies specifications written by agents and deploys the systems they describe. Nalla said Temper makes an application's state machine, meaning its states and the transitions between them, explicit. In his words, "The agent produces a precise description, not arbitrary code. The compilation step is outside the LLM, the same way you hand Rust code to the Rust compiler." The large language model (LLM) writes the description, and compilation happens separately from it.